Thinking from an earlier request of a Claude API tool loop is billed as input on later requests of the same turn. The loop, made of tool calls and the tool results that answer them, is one assistant turn, and its earlier thinking remains in the context on every model. For example, reasoning that Claude produces before its first tool call counts as input on the request that returns that tool's result.